**Code review: a managed settings file for Claude Code in Claude Desktop**

An administrator proposes this file for deployment to every developer's computer. The description adds two follow-up ideas: pick the session's model through an `env` block, and block a claude.ai connector's tools.

```json
{
  "permissions": {
    "disableBypassPermissionsMode": "disable"
  },
  "disableAutoMode": "disable",
  "disableMobileSimulatorTools": true
}
```

**Permission modes.** Managed settings are the right home for both keys, since that keeps users from overriding them. If these are the managed settings in force on the local machine, the mode selector of an SSH session won't offer Bypass permissions or Auto mode, no matter what the remote host sets.

**Delivery.** The file applies to local sessions. If the organization also pushes settings through the admin console, those reach local sessions on Anthropic's API that authenticate with an eligible login, and Claude Code then ignores most of this file by default.

**Simulator tools.** `disableMobileSimulatorTools` blocks Claude's tools for the iOS Simulator pane. Provided this file is the computer's highest-ranked MDM policy or managed settings file, Claude Desktop v4.4212.0 or later keeps the tools off even when server-managed settings allow them or omit the key. The same holds for `browserExternalPageTools` and `disableBrowserExternalNavigation` (v4.4212.0 or later) and for `disableRemotePreviewScripts` (v5.1231.0 or later for the Browser pane). Undoing it means deleting the value everywhere it was set. A user-level `HKCU` registry value shouldn't be used for this.

**The `env` idea.** Rejected. In Desktop's local, SSH, WSL, and Cowork sessions, the managed `env` key can't choose a provider or the session's model, and it can't set `CLAUDE_CODE_DISABLE_FEATURE_FLAGS`.

**The connector idea.** In local and SSH sessions, block a claude.ai connector's tools with the organization's connector tool controls.